**The application had not caught up with the click**

Not every desktop program reacts at once, so code that carries out Claude's computer use actions should pause after acting. Troubleshooting also goes better with a record of everything that ran, covering each action's type, its params and its result. In Python, the record is a `logging.info` call and the pause is `time.sleep(wait_time)` with a default of 0.5, wrapped here as `log_action` and `click_and_wait`:

```python
import logging


def log_action(action_type, params, result):
    logging.info(f"Action: {action_type}, Params: {params}, Result: {result}")


def click_and_wait(x, y, wait_time=0.5):
    click_at(x, y)
    time.sleep(wait_time)  # Allow UI to update
```